If you use Claude Code through Amazon Bedrock, another third-party provider, or the Claude apps gateway, the list of models comes without prices, since your cost is set by that provider or gateway. A figure shows up only on a connection to the Anthropic API, whether direct or proxied by an LLM gateway. Even then it is just a label, with no influence on model selection or billing. The list in question is the picker that `/model` opens.